Marisol runs a research assistant for a city planning office, and she wants Claude to open web pages only from links that turn up in certain tool results, not from links that residents paste into their messages. In the Claude Messages API, the `WebFetchURLSources` object handles this: it decides which sources contribute to the set of URLs that web fetch may fetch.

Each key is a tagged variant. The `user_input` key accepts `all` or `none`, so Marisol would choose `none`. The two tool filters accept four variants: `all`, `none`, `only` (just the results of the tools she names) and `except` (every result apart from those of the named tools). To allow links from certain tools, she uses `only`. Any tool she names in a filter must also be declared in the same request's `tools[]`.